An agent built on Claude Haiku 4.5 or a Claude 4.6 or later model may sometimes start closing out its work as the context limit approaches. If the harness compacts context or permits saving context to external files, as in Claude Code, consider stating that in the prompt. Explain that compaction is automatic, say not to stop early over token budget concerns, and add a line like this:

```text
As you approach your token budget limit, save
your current progress and state to memory before the context window refreshes.
```